"Schedule four posts for next week," a bakery owner tells her social media assistant, and three get queued. No error is logged. The assistant calls `claude-opus-5-6` through the Claude API with `strict: true` on its scheduling tool, which makes inputs follow the tool's JSON Schema.

A mismatched call is one possible cause. Strict calls can go wrong in two ways: the input doesn't fit the schema, or the call names a client tool that the request didn't include. On models later than Claude 5.5, the response can then hold fewer tool calls than expected with no error, so the developer should compare the calls returned with the number requested. In rare cases the response stops with `schema_enforcement_failed`; discard it and run none of its calls. For Claude 5.5 and earlier models, separate structured outputs guidance applies.